A portfolio manager reading a first report on a company wants to know who controls it and who holds the shares. She asks the analyst what a complete answer should contain.

The report template in the initiating-coverage skill, in Anthropic's anthropics/financial-services repository, splits the answer in two. Corporate Structure & Governance covers the entity type (C-Corp, PBC, etc.), the board composition and any special governance features, with a governance diagram if applicable. Ownership Structure covers major shareholders and their ownership percentages, strategic investors, employee ownership and insider ownership trends.

The second part carries a condition: the template marks Ownership Structure "[if disclosed]". The analyst includes it only when the holdings have been disclosed. For a company whose ownership is undisclosed, the manager would still get the entity type, the board composition and the governance features.